**No MCP UI elements in Claude for Desktop**

Claude for Desktop does not display its Model Context Protocol (MCP) interface elements until one or more servers have been set up correctly. Someone who sees no MCP UI should therefore check the app's configuration file, `claude_desktop_config.json`, for a valid server entry. Those entries belong under the key `mcpServers`, as in this Windows example for a compiled weather server:

```json
{
  "mcpServers": {
    "weather": {
      "command": "C:\\ABSOLUTE\\PATH\\TO\\PARENT\\FOLDER\\weather\\target\\release\\weather.exe"
    }
  }
}
```